A screenwriting assistant's renderer crashes on one agent reply because it expects text in every content block. The offending block looks like this:

```json
{"type": "redacted"}
```

In Claude Managed Agents (in beta, header `managed-agents-2026-04-01`), message content in agent events can include this block. It is a placeholder for content withheld by Anthropic model policy, and it has no fields other than `type`. There is nothing inside to recover, so the renderer should check the type first and show a short notice in that spot.

The block travels in one direction. Redacted blocks appear only in content the platform emits. If the screenwriting tool builds a user event, such as `user.message`, from earlier agent content, it has to strip them out first. The API rejects a user event that includes one with a 400 error.